A weekly health report on a single InHeat project is available in Claude through InHeat Control, the read-only plugin for InHeat customers in the European Union. The report's scope is one project. The Claude marketplace listing describes the feature as "Weekly health report for one InHeat project", and the command that generates it is the following:

```
/project-health
```